`/hookify:list`, the rule-listing command of the hookify plugin in Anthropic's claude-plugins-official repository, has a separate response for projects with no rules. Claude is told to show the heading "No Hookify Rules Configured", state "You haven't created any hookify rules yet." and offer three ways to get started:

```
1. Use `/hookify` to analyze conversation and create rules
2. Or manually create `.claude/hookify.my-rule.local.md` files
3. See `/hookify:help` for documentation
```